**`CLAUDE_CODE_HOST_SCHEDULED_RUN`, `CLAUDECODE` and `CLAUDE_CODE_CHILD_SESSION`: limits on scheduled-run declarations**

`CLAUDE_CODE_HOST_SCHEDULED_RUN` has to be present at process start for Claude Code to honor a scheduled-run declaration, which is a message a TypeScript Agent SDK application (v0.3.280 or later) marks with the origin below. `CLAUDECODE` and `CLAUDE_CODE_CHILD_SESSION` work in the opposite direction: if the process environment carries either one, Claude Code ignores the declaration. The declared `fireReason` has its own rule. Claude Code keeps it only when it consists of 1 to 32 lowercase letters or underscores.

```typescript
origin: { kind: "task-notification", subkind: "scheduled-trigger", fireReason: "catch_up" }
```